`stream=True` on `messages.create()` is one fix for the `ValueError` that the Claude API Python SDK raises on a non-streaming call with a large `max_tokens`. The SDK raises it for requests it estimates will exceed about 10 minutes, as idle connections drop. The `messages.stream()` helper fixes it too. Code that has to remain non-streaming can override `timeout` explicitly, which suppresses the guard. With `stream=True` the call yields raw events and accumulates no final message:

```python
for event in client.messages.create(
    model="claude-opus-5-6",
    max_tokens=64000,
    messages=[{"role": "user", "content": "Write a long story"}],
    stream=True,
):
    print(event.type)
```